**Q: What syntax makes a picture show up as a thumbnail in the hill-climbing report for a Claude app, and is the path relative to the trace?**

Use a markdown image reference, with the path written from the flow root rather than from the trace file:

```
![](<path from flow root>)
```

Store the image as a sidecar file outside the trace text, and place the reference at the point in the turn where the image appeared. Any other binary payload gets an ordinary markdown link to its sidecar file. The report then shows a thumbnail for the image, and the analyzer subagent, which reads train transcripts to propose changes, can still open the real file.